A search system sometimes has to retrieve at two granularities, finding individual chunks (pieces of a document) as well as whole documents. Among Voyage AI's embedding models, which turn content into vectors that can be compared by meaning, the one recommended for that chunk-level and document-level retrieval is `voyage-context-4`. If the difficulty lies in the media type instead, because the collection includes images and video along with text, the Voyage AI model to use is `voyage-multimodal-3.5`.